A Claude apps gateway deployed on Amazon EKS loses its audit trail unless someone sets up log shipping. Audit events go to the pod's stderr along with operational logs, and by default nothing carries pod logs into Amazon CloudWatch. That differs from the ECS Fargate track of the example AWS deployment, where the `awslogs` driver handles delivery. To close the gap on EKS, install either a Fluent Bit DaemonSet or the Amazon CloudWatch Observability add-on with container log capture turned on.